**Design note: managing Claude API keys in a growing organization**

*Context.* The organization has custom rate limits on the Claude API. Its number of API keys and other secrets keeps rising, which makes them harder to manage securely.

*Decision 1: adopt a Key Management System (KMS).* A KMS is a centralized solution for storing, accessing and managing secret keys, Claude API keys included. It provides:

- one secure, encrypted location for all secrets
- fine-grained access control over who can view or use specific keys
- audit trails that track access and changes
- easy key rotation on a regular basis
- in many products, integration with popular cloud platforms and development tools

*Decision 2: rotate on a fixed schedule.* Rotation means creating new Claude API keys and deactivating the old ones. We will do this every 90 days, the example interval Anthropic gives for a consistent schedule. The routine minimizes the risk if a key is ever compromised.

*Decision 3: scan repositories.* Regular checks of source control for accidentally committed secrets become part of the development workflow, so that exposure of API keys and other sensitive information is caught and prevented.

*Decision 4: set limits in the Claude Console.* Organizations with custom rate limits should configure spend limits on the Spend limits page (platform.claude.com/spending/spend-limits) and workspace rate limits on the Rate limits page (platform.claude.com/spending/rate-limits). These serve as a safeguard if a leaked key or an errant script produces usage that nobody expected.